A bakery owner wants Claude to write her weekly supplier orders the same way each time. She has heard that reusable instructions live in a file, and she assumes that means programming, which she has never done.

A Claude skill needs no programming. It is an ordinary folder with a name, and inside is a plain text file called SKILL.md, as in day-planner/SKILL.md. The file says in plain English how the job should be done. Its format is Markdown, ordinary text with a few symbols: # marks a heading and - marks a list item. The body of her file could look like this:

```markdown
# Supplier order

## Steps

- List each item with its quantity.
- Group the items by supplier.
```

The lines at the very top of the file, which come before this body, give the skill's name and when to use it.